An editor at a regional magazine sits on years of archived articles and asks whether any publisher had used an AI model to make an old catalog useful again. Lonely Planet is one example. Anthropic described it as one of the world's most trusted sources of travel information and reported, on August 23, 2023, that its team was using Claude 2 on Amazon Bedrock for two aims: to unlock decades of travel content and to help customers plan memorable trips. Claude 2 was Anthropic's state-of-the-art model at the time, and Amazon Bedrock is a fully managed service that makes foundation models available through an API. The editor can cite Lonely Planet's use as of August 2023.